The upgrade went in on Monday, the seed-catalog company's order agents misbehaved by Wednesday, and the developer redeployed the previous version. It won't run against the database, which the newer version has already migrated.

This is the case that calls for a database restore in self-hosted Claude Managed Agents: you roll back an upgrade, and the old release refuses the migrated database. The restore replaces the deployment's database with a backup and starts the release that the backup came from, so the old software gets a database it accepts.

The price is lost data. Everything that clients have written since the backup started is discarded, which for this company means the agent activity recorded after the pre-upgrade backup began. The steps load the backup into a second database first, then swap names with the current one.